**New to Bedrock here. What string identifies the model, and why do examples start with "global."?**

On Amazon Bedrock's `bedrock-runtime` endpoint, which serves the `InvokeModel` and `Converse` APIs, you call a Claude model by passing its inference profile ID. That ID has three parts: a prefix, a period, and the base model ID. For Claude Opus 5.6, the prefix `global` plus the base ID `anthropic.claude-opus-5-6` gives:

```text
global.anthropic.claude-opus-5-6
```

The prefix sets where AWS routes your request through cross-region inference (CRIS). The prefixes are `global`, `us`, `eu`, `jp` and `au`. Each model takes its own subset of them; Claude Opus 5.6, for instance, takes `global` and `us`.